**Change plan: switching the operator service account**

A platform team plans to change its app's operator service account. The app uses Linked billing in Claude Platform OAuth (beta), where a connection ties each customer's Claude organization to a user profile in the team's organization.

**Who is affected.** A connection has a refresh token if the customer approved `offline_access`. Those customers must be linked again after the change if the app uses their OAuth tokens. While building the list, the team adds other refresh-token customers who need the same work:

- the refresh token is close to its 1-year expiry;
- the refresh token was lost or leaked, or the code exchange's response was lost;
- a refresh returned `invalid_grant`, or a failed refresh stopped the team's refreshing, once a suspension and a cause on the team's side are ruled out.

**Why a new approval isn't enough.** While a connection with a refresh token is active, linking again requires an unlink and then an approval. That holds even when the team no longer has the token.

**Steps per customer.**

1. Agree on a time with a person who holds the Admin or Billing role in the customer's organization.
2. Unlink the customer if the profile shows **Linked**.
3. Send them to approve with their existing user profile and the same scope, `offline_access` included.
4. Replace the stored `connection_id` and OAuth tokens with the new ones. The profile returns to **Linked**.

**The gap.** Billing through the connection is stopped from the unlink until the new code exchange succeeds. In that window, requests that bill the customer get `403 user_profile_billing_not_authorized`, and those sent with the customer's access token can get `401 authentication_error` instead. The team can serve the customer in the meantime with `bill_to: "self"`, at its own cost.